The director of a community theater is hiring a box office lead. He wants one document covering everything from the weeks before arrival to the third month, and he wonders what shape it would take if Claude drafted it.

With the `/onboarding` skill from Anthropic's HR plugin (anthropics/knowledge-work-plugins), the output is a Markdown onboarding plan. It opens with this header:

```markdown
## Onboarding Plan: [Name] — [Role]
**Start Date:** [Date] | **Team:** [Team] | **Manager:** [Manager]
```

Eight sections follow, in order: Pre-Start (Before Day 1), Day 1, Week 1, 30-Day Goals, 60-Day Goals, 90-Day Goals, Key Contacts and Tools Access Needed. The first six move forward in time. The last two are tables, one saying whom to ask for what and the other recording which tools the new box office lead needs.